Ahmed keeps the books for three small clients, each on a different accounting system. One of them asks why her overview labels the revenue line differently from a friend's.

The explanation lies in how the business-pulse skill, in Anthropic's small-business plugin, reads each ledger for its one-page snapshot:

- **QuickBooks:** cash balance, month-to-date revenue, outstanding receivables and overdue invoices.
- **Xero:** cash position, receivables and P&L (profit and loss) trend.
- **Zoho Books:** bank balances, invoiced revenue and overdue invoices.

Ahmed's client uses Zoho Books. The skill notes that there is no P&L endpoint for it, so the revenue line shows invoiced revenue, and the pulse says so. The label tells her that the figure reflects what she has invoiced.